`dashboardMeetingParticipantsQOSSummary` is the operation ID of a Zoom QSS API endpoint that lists the QoS Summary for a meeting's participants. The QSS reference of the partner-built Zoom plugin for Claude places it under the Dashboards tag and gives its summary as "List meeting participants QoS Summary". The request uses the base URL `https://api.zoom.us/v2` with this method and path:

```
GET /metrics/meetings/{meetingId}/participants/qos_summary
```